**Changing the model or contacting support for auto mode checks**

A Claude Code session on an older Amazon Bedrock model doesn't get auto mode's server-side checks, and the fix is moving to a supported model or inference profile. `/status` marks this case with `not offered for this model` in its **Auto mode server** row. A separate case exists where the checks simply aren't available to the session, and that one goes to support. Its marker in the same row is the shorter phrase `not offered here`.